**Lint rules: a Python preflight check for Claude Messages API requests**

This plain Python function inspects a request dictionary and flags settings affected by June 2026 changes.

```python
def preflight(req):
    notes = []
    model = req["model"]
    thinking = req.get("thinking", {})

    if model == "claude-opus-4-1-20250805":
        notes.append("Deprecated; migrate to claude-opus-4-8")

    if model in ("claude-fable-5", "claude-mythos-5"):
        if thinking.get("type") == "disabled":
            notes.append("Disabling thinking is unsupported")
        if "budget_tokens" in thinking:
            notes.append("Manual thinking budget: 400 error")
        if req["messages"][-1]["role"] == "assistant":
            notes.append("Assistant prefill: 400 error")
    return notes
```

**Rule one.** Claude Opus 4.1 was deprecated on June 5, 2026, with Claude API retirement scheduled for August 5, 2026. Anthropic recommended Claude Opus 4.8 as the replacement.

**Rules two to four.** At their June 9, 2026 launch, Claude Fable 5 and Claude Mythos 5 had adaptive thinking as their sole, always-on mode, and `thinking: {"type": "disabled"}` was not supported. A manual extended thinking budget returned a 400 error, and so did assistant prefill, where the request supplies the start of the reply.

**Advisory checks worth adding.** Newer tool versions arrived on June 11, 2026, none needing a beta header. `code_execution_20260521` stated the code execution tool's 90-second per-cell time limit in the tool description, so Claude could budget long-running cells. For the web search and web fetch tools, `web_search_20260318` and `web_fetch_20260318` brought `response_inclusion`, a parameter for agentic workflows that removes consumed result blocks from the API response. A request that uses that parameter should name one of those two versions.